Consider an agent that only edits and runs code and never has to look anything up online. In Claude Managed Agents, its environment will not rein in `web_search` or `web_fetch` if that environment is self-hosted or uses `unrestricted` networking, because neither setup limits those tools. The recommended step for such a job is to disable them in the agent toolset, by giving each tool's `configs` entry `enabled: false`.